**I've wired up a few Zoom Phone APIs, and my impression is that Audio Library calls have a plain scope with no suffix, while things like auto receptionists don't. Is that right?**

That matches the granular scopes reference in the Zoom plugin from `anthropics/knowledge-work-plugins`. Each Zoom Phone Audio Library endpoint comes with three variants: one without a suffix, one ending in `:admin`, and one ending in `:master`. Getting an audio item shows the full set:

```
phone:read:audio
phone:read:audio:admin
phone:read:audio:master
```

The Auto Receptionists, Billing Account, Blocked List and Call Handling endpoints have no unsuffixed form listed. For those four groups, only the `:admin` and `:master` variants appear.